The Interim Analysis Plan template in Anthropic's clinical-trial-protocol skill (anthropics/healthcare) is a table with one row per look at the data. Beside the name of each analysis, its columns give the timing, information fraction, efficacy boundary, futility boundary and alpha spent. The skill's Step 4 reference adds that confidence intervals and p-values are adjusted for multiple looks, and that estimates are adjusted for early stopping bias if applicable. If the trial stops early, the report gives the reason, the results and the analyses conducted.